**Q: Our old language still works. Why switch?**

Anthropic's Code Modernization Playbook treats this under technology stack modernization, which means replacing outdated languages and frameworks with modern alternatives that support current development practices and attract top talent. It says new technologies bring immediate benefits in performance, security and developer productivity.

On performance, the playbook credits modern runtime environments with garbage collection, just-in-time compilation and hardware optimization that legacy systems cannot match. On security, it says vulnerabilities decrease significantly with actively maintained technologies, because those receive regular updates and patches.